**Finding the project root, detecting the web and persisting variables in a Claude Code hook**

A hook script that needs the root path of the project can read it from `CLAUDE_PROJECT_DIR`. To tell whether it is running in a web environment, it checks `CLAUDE_CODE_REMOTE`, which is true in that case. A SessionStart hook, which fires when a session begins or resumes, persists variables by way of `CLAUDE_ENV_FILE`. Together with the ordinary variables from the user's shell, these are among the environment variables Claude Code exposes to hooks.